**A 71.9% score and what actually drove the bill**

A net loss of seven cases sank one instruction for a retail agent on Claude Sonnet 5 at `low` effort: restricting human transfers to explicit requests repaired 3 cases, while a generic "say what you can and can't do" template spoiled 10. At 71.9%, the change was rolled back. Rewording in general altered behavior without lasting benefit there, and spending per task tracked how many turns occurred and how much cached prefix each one re-read. Anthropic observed this on tau2-bench retail on September 6, 2026, using the Claude API skill's `hillclimb` command.